**One-way reasoning carryover**

Reasoning carryover for Claude Opus 5.6 works inbound only. When a Messages API conversation changes models, Claude Opus 5.6 takes up reasoning from Claude Opus 5.5, Claude Sonnet 5.6, Claude Haiku 5.5 and earlier models in those classes. In the Fable and Mythos families, only Claude Fable 5.2 and Claude Mythos 5.2 qualify. Outbound, no other model receives Claude Opus 5.6's reasoning, and neither a rollback nor a refusal fallback is an exception.